Priya runs marketing for a cycling shop. She defined a green and charcoal palette for her launch deck, but the finished file opens in standard Office colors.

The cause is a limit of pptxgenjs: it cannot write theme colors. The pptx skill in Anthropic's anthropics/skills repository handles this with `applyTheme`, from `scripts/apply_theme.js`, run after the file is written:

```js
await pres.writeFile({ fileName: "deck.pptx" });
await applyTheme("deck.pptx", THEME);
```

`THEME` is the object holding the deck's name, fonts and hex colors. Until `applyTheme` runs, scheme colors (references such as those from `pres.SchemeColor`) resolve to Office's stock palette, which is what Priya is seeing.

If a scheme color was placed in a hex-only option, such as `shadow.color`, `applyTheme` throws and changes nothing. The skill says to fix what the error names and rebuild.